**Age verifications in the Compliance API activity feed**

A search for age verifications in the Claude Compliance API endpoint `GET /v1/compliance/activities` turns up only older records. The feed has stopped recording these verifications, yet it continues to return the ones captured before it stopped. An absence of recent entries therefore reflects the retirement of the activity type and says nothing about whether ages are being verified. The retired type is named `age_verified`.